**Checking whether a line is generated before changing it**

Contributors to the Anthropic SDK for TypeScript are told by its CLAUDE.md to check a line's origin before editing. The method compares the file with pure generator output: after `git fetch origin <sha>`, run `git diff <sha> -- <path>`, and whatever exists only in your copy was written by hand. The most recent SHA comes from this command:

```sh
git log -1 --grep='^Stainless-Generated-From: ' --format='%(trailers:key=Stainless-Generated-From,valueonly)'
```

It reads a trailer that generator-produced commits carry and hand-written commits lack, `Stainless-Generated-From: <sha>`.